**Briefing: measuring and limiting cost on Claude Managed Agents**

*Scope.* Claude Managed Agents, Anthropic's hosted runtime for stateful agents, runs agents in sessions. Four notebooks in anthropics/claude-cookbooks deal with what a session spends.

*A hard ceiling.* `CMA_cap_session_spend.ipynb` enforces a spending limit on a single session. The limit is the `budget` field on `sessions.create`, and the amount is expressed in cents, so "500" means $5. The notebook covers `session.usage` snapshot events, `usage.list_cost`, and the `budget_reached` pause. The cap can later be raised, lowered or removed through `sessions.update`.

*Supervision by webhook.* `CMA_operate_in_production.ipynb` presents webhook patterns for `session.budget_reached` and `session.status_idled`, which support cost supervision and human-in-the-loop work without long-lived connections. The same notebook handles MCP toolsets, vaults for per-end-user credentials, `inference_geo` pinning for residency, and the CRUD verbs of the resource lifecycle.

*Delegating to cheaper workers.* In `CMA_plan_big_execute_small.ipynb`, a frontier orchestrator hands token-heavy web reading to cheap workers running in parallel. The result is compared with a solo-frontier control matched for rigor. Costs are metered per thread with `usage.list_cost`, while a session `budget` guards the fan-out.

*Consulting a stronger model.* `CMA_consult_an_advisor.ipynb` turns the arrangement around: a mid-tier agent does the work and asks a stronger model for advice mid-turn. The advisor is declared as `{"type": "advisor"}` in `multiagent.agents`. Per-consultation cost comes from the `usage` of the advisor thread. The notebook also follows the `anthropic.advisor` thread lifecycle on the primary stream and covers the redacted delivery arm.

*Caution.* The price of a cache read differs by model, so no one figure applies to all of them.